**Writing an MCP task answer that older Claude Code versions accept**

To keep a Model Context Protocol (MCP) server's task answer working on both older and newer Claude Code versions, follow two rules. Include `createdAt`, `lastUpdatedAt`, and `ttlMs` every time, and never send `pollIntervalMs` as `null`: give a number such as `10000` or omit the field. Newer versions tolerate a missing field or a `null` interval, so a server can pass its tests there and still fail for some users with the `Unsupported result type` error. The versions that reject such answers are those before v2.1.317.